**Shaping what an agent gets from the web**

Three needs come up once an agent in Claude Managed Agents (beta) uses the web: deciding which sites are reachable, limiting how much content a fetch brings back, and getting search results suited to a place. Domain lists, a fetched-content cap and a search location answer them in that order. Amazon Bedrock lacks both built-in web tools, so the settings have nothing to act on there. All three are set in the `configs` entries for `web_fetch` and `web_search` within `agent_toolset_20260401`, next to `enabled` and `permission_policy`.